Halfway through a setup checklist, the developer of a tabletop-game rules assistant hits three blanks: how to prove she owns her Google Cloud project, how to opt it in, and which Claude models qualify. She has been filling gaps from memory and forum guesses.

Her checklist is for Enterprise Frontier Safeguards (EFS), a beta feature on Google Cloud's Agent Platform that keeps encrypted copies of covered prompts and responses in the project's Cloud Storage buckets. Two documents fill the blanks.

The setup guide from her Anthropic account team has the full steps for setting keys and buckets with the beta data controls API. It explains how to meet that API's requirements (proof of project ownership, Anthropic's approval, and a Claude Console organization not managed through a cloud provider) and how to opt the project in.

Google's EFS documentation gives the supported models and enrollment steps: https://docs.cloud.google.com/gemini-enterprise-agent-platform/models/partner-models/claude/enterprise-frontier-safeguards